Token usage for the advisor tool's model became visible in traces on December 16, 2026. Each time the advisor tool calls its model, a span named `anthropic.model_request` carries that model and the token usage of the call. The same day brought coverage of compactions in Claude Managed Agents sessions. Both additions belong to API tracing on Claude Platform.